**A conversation about half-finished translations**

A junior engineer brought a question to her mentor about their translation service, which runs on Claude Opus 4.6 through the Claude API.

"When a long chapter got cut off, the old code sent the partial translation back as an assistant message and let Claude keep writing. What is that called, and why did we remove it?"

"That's a prefill: you supply the start of the assistant's message and Claude continues from it. Claude 4.6 and later models and Claude Mythos Preview answer with a 400 error if the last assistant turn is prefilled. Earlier models still take it, and assistant turns elsewhere in the history are fine."

"Doesn't that cost us a capability?"

"Rarely. Intelligence and instruction following have advanced enough that most uses of prefill aren't needed. For us, the request to continue moves into a user message that includes the final text of the broken response."

He showed her the template:

```text
Your previous response was interrupted and ended with `[previous_response]`. Continue from where you left off.
```

"So I substitute the closing words of the partial translation for the placeholder. Do I always have to stitch two pieces together?"

"No. Consider why the continuation exists. Our overnight batch only continued because something failed or came back incomplete. When continuation is part of error handling or incomplete-response handling, and repeating the call has no UX penalty, you just retry the request. Nobody watches the overnight job, so it retries."

"And the live editor, where the customer has already read four pages?"

"Starting over there would hurt the experience, so the condition for retrying isn't met. That path sends the user message with the quoted ending."